**Review comments on a slide about Claude models and deep research**

The draft slide reads: "Claude Fable 5.1 beats Claude Sonnet 5.5 by 5 points on DeepResearch Bench II, which would place it high on the leaderboard." Four changes are needed before it is shown.

**1. State the sample.** DeepResearch Bench II (Li et al., arXiv:2601.08536, 2026) contains 132 research tasks in 22 domains, marked against binary rubrics derived from experts. Anthropic's measurement of November 3, 2026 used 50 of them, taken from all themes and split evenly between English and Chinese. Each task got one attempt, and each setting was run 3 times.

**2. State the effort level and the task set.** Effort is a setting that trades cost for intelligence. The 5.2-point margin (95% interval 4.0 to 6.5) is Fable 5.1 at `high` over Sonnet 5.5 at `high`, on the 44 tasks that every setting answered and the judge fully graded. On the same tasks Fable 5.1 at `high` led Claude Opus 5.5 at `medium` by 2.8 points (1.4 to 4.3).

**3. Add the 50-task result.** With refused or stopped attempts scored as 0, Sonnet 5.5 reached 56.8% and Opus 5.5 54.6%. Fable 5.1 reached 54.7% at `low`, 56.6% at `medium`, and 57.0% at `high`. Against Sonnet 5.5, Fable 5.1 at `high` was then 0.2 points ahead (-5.5 to 5.9) and Opus 5.5 was 2.2 behind (-7.6 to 3.2). Both intervals contain zero.

**4. Delete the leaderboard clause.** Claude Opus 4.6 graded these runs under the benchmark's rubric protocol. The original benchmark has a different judge, and an Anthropic judge may favor the house style. The scores cannot be compared with the leaderboard.